The table of recipes in the Claude Cookbooks README (GitHub repository anthropics/claude-cookbooks) is the linked list of the collection's guides and notebooks. It is organized into five categories, which appear in this order: Capabilities, Tool Use and Integration, Third-Party Integrations, Multimodal Capabilities, and Advanced Techniques. Each category lists its recipes as links.